An author who wants to improve an Agent Skill needs evidence about what to change, because assumptions about its use can be wrong. That evidence comes from watching Claude at work with the Skill loaded. Does it open files in a surprising order? Does it skip a reference to an important file, return again and again to one file, or leave a bundled file untouched? These four checks cover unexpected exploration paths, missed connections, overreliance and ignored content, and together they form the practice of observing how Claude navigates Skills.